**Two audiences for EFS, two starting points**

*We've got a customer-facing product and an internal organization where employees work with Claude, all on Claude Platform on AWS. I was going to push both through the same portal flow. Any problem with that?*

Yes: only one of them belongs in the portal. The route to Enterprise Frontier Safeguards (EFS) depends on whose work it covers. To offer EFS to your customers, an admin starts in the Verification Portal and accepts the terms, and you then ask your Anthropic account team for the remaining steps. To cover your own team's work in the internal organization, skip the portal and contact the account team. Claude Models on Google Cloud (Anthropic managed) splits the two cases the same way.